`req.rawBody` is the property where the Zoom plugin's Express chaining example keeps the unparsed request body. It is filled in by the `verify` callback passed to `express.json`, which converts the buffer to a UTF-8 string. The example needs it because a Zoom webhook signature is computed over the raw request body.

```js
app.use(express.json({
  verify: (req, _res, buf) => {
    req.rawBody = buf.toString('utf8');
  },
}));
```